Usage totals at an online bookstore are off by a few requests that no employee remembers sending. The developer also wants the rest broken down by which Claude product they came from.

One field handles both. In requests that Inference hooks (Claude Enterprise organizations only) sends to an AI security server, `source.application` names the Claude product. Common values are `claude-ai`, `claude-code`, and `cowork`. Connection tests and automatic circuit-breaker recovery checks use `config-test`, which can be left out of the totals. The field is an open string, not a closed enum: new values may appear, and the server must not reject a request over one it doesn't recognize. In Python:

```python
app = frame["source"]["application"]
if app == "config-test":
    bucket = None  # skip in usage totals
elif app in ("claude-ai", "claude-code", "cowork"):
    bucket = app
else:
    bucket = "other"
```